Git tags on the repository that hosts a Claude Code plugin are what a version constraint on that plugin resolves against. A version constraint is a semantic-version range, such as `~2.1.0`, that another plugin declares for a dependency:

```json
{ "name": "secrets-vault", "version": "~2.1.0" }
```

The maintainer of `secrets-vault` should therefore tag its releases so that ranges like this one can resolve. Tag-based resolution covers git-backed sources only.